**`500` compared with `503` (Plugins API)**

`500` in the Claude Enterprise Plugins API reports an internal error. `503` usually reports a temporary failure, though "usually" means not always. For a `503`, retry with backoff (growing waits between attempts) and stop at a limit that you choose. Do so only when the request is safe to repeat, as reads and validations are; an upload might have been stored despite the error.